A project manager at a company that builds regulated software uses Claude every day and wonders whether it can help her look through the lifecycle records her teams keep. She opens the Claude marketplace on claude.com and finds an entry for Ketryx. Its one-line description reads "Search and explore regulated software lifecycle data," which matches what she wants to do.

The listing sits at https://claude.com/marketplace/plugins/ketryx and carries an "Add to Claude" link, which opens in a new tab. That link is how Ketryx can be added to Claude. Searching and exploring are the two activities the description names, and the data in question is lifecycle data for regulated software, so she knows from the entry itself what kind of material Ketryx is meant to cover.